**Cleanup map: what an `ant` admin sign-in leaves behind**

An administrator who signs in to `ant`, the Claude Platform CLI, with the following commands changes three separate things.

```bash
unset ANTHROPIC_API_KEY
ant auth login --profile admin --admin
export ANTHROPIC_AUTH_TOKEN=$(ant auth print-credentials \
  --profile admin --access-token)
```

| Leftover | Where it applies | How to undo it |
|---|---|---|
| `admin` is the active profile | Other shells too | Depends on whether another profile exists |
| The `admin` credential | On disk | `ant auth logout --profile admin` |
| Changed environment variables | Only the shell that ran the commands | Close the shell or reset the variables |

**Active profile.** This is the stored sign-in used by commands that name no profile. While it's `admin`, clients in other shells that depend on it, the `ant` CLI among them, can run as an admin.

- *Another profile exists:* reactivate the one that was active before the sign-in. For `default`, that's `ant profile activate default`.
- *`admin` is the only profile:* there's nothing to switch to, so run `ant auth logout --all`. It revokes the tokens on the server and removes all profiles and credentials, which keeps `admin` from staying active.

**Credential.** Switching profiles doesn't delete it. Keep it if the next admin session will use it. Otherwise, `ant auth logout --profile admin` revokes that profile's tokens on the server and deletes the credential. Substitute your own profile name if you signed in under a different one.

**Variables.** Closing the shell undoes the `unset` and `export`. To continue in the same shell, unset `ANTHROPIC_AUTH_TOKEN`, and set `ANTHROPIC_API_KEY` again if you use an API key.